Tracing a piece of code back to its governing nodes is one of four tasks that a Claude marketplace plugin says it supports for coding agents. Its listing names the other three as reading plans made with Tree-Structured Planning (TSP), routing implementation work, and recording progress back to the canvas. The plugin that offers this set of functions is called Tree-Structured Planning, after the planning approach it integrates.